**Layout of `BetaToolRunnerParams`**

*Question:* `BetaToolRunnerParams` in Go: flat or nested? I wrote `Model` and `Messages` directly in the literal.

*Answer:* Nested, with two levels. For the Anthropic Go SDK's beta tool runner, the request settings `Model`, `MaxTokens` and `Messages` belong inside the `BetaMessageNewParams` field, whose type is `anthropic.BetaMessageNewParams`. `MaxIterations` stays outside, as a sibling of that field at the top level.

```go
params := anthropic.BetaToolRunnerParams{
    BetaMessageNewParams: anthropic.BetaMessageNewParams{
        Model:     "claude-opus-5-6",
        MaxTokens: 16000,
        Messages: []anthropic.BetaMessageParam{
            anthropic.NewBetaUserMessage(anthropic.NewBetaTextBlock("What's the weather in Paris?")),
        },
    },
    MaxIterations: 5,
}
```

So move your `Model` and `Messages` lines one level down. The finished value is the second argument of `client.Beta.Messages.NewToolRunner`, after the slice of tools.